When net income is compared with shareholders' equity, the result is return on equity, written `ROE = Net Income / Shareholders' Equity`. Comparing the same net income with total assets produces return on assets, written `ROA = Net Income / Total Assets`. The two ratios therefore share a numerator and differ only in the denominator. These are the definitions given to Claude by comps-analysis, the peer-comparison skill in the market-researcher plugin of Anthropic's financial-services repository.